# Questions about auto mode and isolation in Claude Code

**Are permission modes a kind of sandbox?**
They are not. A permission mode acts before a tool call: it determines whether the call runs and whether Claude Code prompts you first. Isolation acts afterward, restricting what a command can access while it runs. The two complement each other, because once a mode lets actions through without asking, the isolation boundary caps what those actions can reach.

**What does auto mode put in place of the prompt?**
A classifier that reviews actions. It is a per-action control, and it should not be mistaken for an isolation boundary.

**Must an auto mode session run in a container?**
Isolation is not required for auto mode in the way it is for `--dangerously-skip-permissions`, the flag that lets Claude act without asking and that should always run inside a container, a VM, or the sandbox runtime. For unattended auto mode runs, a boundary still contributes defense in depth.

**Which environment suits an unattended run?**
The starting points are identical for auto mode and for `--dangerously-skip-permissions`: the preconfigured dev container, any container or VM, or the sandbox runtime. The runtime is a beta research preview that encloses the whole Claude Code process without Docker.

**Could the built-in sandboxed Bash tool serve as that boundary?**
Not by itself. It restricts shell commands only, so it falls short for fully unattended runs in either mode.